**How Anthropic's early access period works: the case of Claude Opus 4.6**

Anthropic lets a small group of customers use a new Claude model before the public does. According to the company's article "Behind the model launch: What customers discovered testing Claude Opus 4.6 early," published February 9, 2026, these customers get access days before the model goes live, and what they receive are pre-production research models. They run the models against real workloads to answer three questions: what the model is great at, where it breaks, and whether it is ready to ship to their own users the moment Anthropic launches it publicly.

Four companies described their early access period with Claude Opus 4.6 for the article: Harvey, bolt.new, Shopify and Lovable.

The information flows back to Anthropic as well. The company said that the testers' honest assessments of what works and what doesn't directly shape the version of the model it ultimately ships. It acknowledged that not all of the feedback on Claude Opus 4.6 was glowing, and it treated that as the purpose of the exercise. In Anthropic's account, the process works only because teams are as candid about what is not working as they are about what is.

Paulo Arruda, a Staff Engineer at Shopify, gave a tester's view of the same arrangement. "We're not just passive testers — we're partners in development," he said. "When we identify issues or patterns, Anthropic listens and iterates."